Anyone who uses Claude Code alongside a self-hosted Claude Managed Agents server has to check which `ant` CLI profile is the default. It must be some profile other than the server's login profile, or Claude Code can pass the developer's token to the Claude API. The server stays usable under that arrangement. With `ANTHROPIC_BASE_URL` pointing at it, `ant beta:worker` commands arrive there, and the remaining `ant` commands pick up the login profile when given `--profile cma-server`.